Moving a podcast fact-checking tool from Claude Models on Google Cloud (Google managed) to Microsoft Foundry (hosted on Anthropic) raises one worry. The tool runs on Claude Mythos 5.2 and depends on reasoning over each search result before it searches again. Will that survive the move?

It will. The behavior is interleaved thinking, meaning thinking between tool calls, and both platforms share one model list for it. On Microsoft Foundry (hosted on Anthropic), it is available through the Messages API on Claude Fable 5.2, Fable 5.1, Fable 5, Mythos 5.2, Mythos 5.1, Mythos 5, Opus 5.6, Opus 5.5, Opus 5, Opus 4.8, Opus 4.7, Opus 4.6, Sonnet 5.6, Sonnet 5.5, Sonnet 5, Sonnet 4.6 and Haiku 5.5.

Because it is on by default as part of adaptive thinking, the developer keeps Claude Mythos 5.2. Microsoft Foundry (hosted on Azure) is a separate hosting with a shorter list.